Section 10.1.12, Conflict of Interest Policy, belongs to FDA-Clinical-Protocol-Template.md, the clinical trial protocol template in the clinical-trial-protocol skill of Anthropic's anthropics/healthcare repository. Its instruction reads: "This section should include a description of how the study will manage actual or perceived conflicts of interest." Example text follows the instruction as a guide, and protocol writers customize it as needed.